Years of patches have left a help-desk ticket router with model names pinned in a dozen files. Ahead of a move to Google Cloud billing, its maintainer searches the repository, collects the Opus, Sonnet and Haiku strings, and needs something to check them against.

These are the IDs from those families that Claude Models on Google Cloud (Anthropic managed) offers:

- **Claude Haiku:** `claude-haiku-5-5`, `claude-haiku-4-5-20251001`
- **Claude Sonnet:** `claude-sonnet-5-6`, `claude-sonnet-5-5`, `claude-sonnet-5`, `claude-sonnet-4-6`
- **Claude Opus:** `claude-opus-5-6`, `claude-opus-5-5`, `claude-opus-5`, `claude-opus-4-8`, `claude-opus-4-7`, `claude-opus-4-6`, `claude-opus-4-5-20251101`

They are identical to the Claude API's IDs, so a string that matches the list needs no edit. Only Claude Haiku 4.5 and Claude Opus 4.5 have a date in the ID. Claude Opus 4.5 (`claude-opus-4-5-20251101`) is deprecated, which makes any file that pins it worth flagging. Deprecation dates follow the Claude API's lifecycle schedule.